A successful response with zero rows is ambiguous when querying Claude usage or cost through the beta Usage and Cost Analytics API. Filters fail silently there: a mistyped workspace ID or model name selects no rows, with no error to flag it. A range so recent that none of its data has arrived looks just as blank. To sort these out, recheck each ID and `models[]` value, then inspect `data_refreshed_at`, which is `null` beside the empty `data` when nothing has landed for the range.